Model responses, tool content, system prompts and raw API bodies that Claude Code records as OpenTelemetry attributes are limited to 61440 UTF-16 code units (60 KB) by default, with the truncation marker counted inside that total. A team that wants less telemetry volume can pick a smaller number. A larger number is appropriate only when the telemetry backend takes attribute values above 64 KB. From Claude Code v2.1.214 onward, the environment variable for this limit is `CLAUDE_CODE_OTEL_CONTENT_MAX_LENGTH`.

```json
{
  "env": {
    "CLAUDE_CODE_OTEL_CONTENT_MAX_LENGTH": "20480"
  }
}
```